Staff at an insurance brokerage complain that Cowork tasks sometimes crawl or fail partway, and the systems administrator has only their screenshots to go on. He wants to know which step is slow or breaking.

Cowork's OpenTelemetry monitoring, on Team and Enterprise plans, logs a `tool_result` event when a tool completes execution. Besides the standard attributes it carries `event.timestamp`, `event.sequence`, `tool_name`, `tool_use_id`, `success`, `duration_ms`, `error` (if the call failed), `tool_result_size_bytes`, `mcp_server_scope` (for MCP tools), `tool_parameters` and `tool_input`.

He sorts by `duration_ms`, the execution time in milliseconds, to find slow calls. For failures he filters on `success`, which is the string `"true"` or `"false"` and not a boolean, then reads `error`. Tool inputs depend on the content capture settings. Sessions on users' computers need Claude desktop app 1.1.4173 or later.